With her cursor over the archive control, the operations manager of a bike-share service pauses. A credential for Claude's link to the docking station tools has leaked, and she wonders whether anything should come first.

Two things should. The link is a research preview MCP tunnel whose page in claude.ai says "This is a beta tunnel," and an Owner handles both tasks before archiving it. First, on the **Tunnels** page, she selects **Manage keys** under **Tunnels API** and revokes every active Tunnels API key. Second, in **Organization settings > Connectors**, she removes every custom connector that points at the tunnel domain. If the docking tools and a maintenance tool each have a connector on that domain, both go. Only then does she archive the tunnel, which is permanent, and contact the Anthropic account team.